**Q: Zoom Meeting SDK Web, "SharedArrayBuffer is not defined". First fix?**

Serve the app with the required COOP/COEP headers. That is the first step given by the partner-built Zoom plugin for Claude in its Meeting SDK Web reference on SharedArrayBuffer and gallery view. The COOP/COEP headers are response headers whose purpose here is to let `crossOriginIsolated` become true, meaning that the browser treats the page as cross-origin isolated. After adding them, check this value in the browser DevTools console:

```js
window.crossOriginIsolated
```

It should be `true` for features that depend on SharedArrayBuffer. The headers only make isolation possible: the same reference warns that some iframes and proxies break isolation, so the value can still fall short in those contexts.